**Which value names a Skill's mounted directory and downloaded archive**

When a Skill's files are mounted, the top-level directory they sit in carries the Skill's slug, and a downloaded archive uses that same slug as its base name. A developer can read the value from the Claude API's response to `POST /v1/skills/{skill_id}/versions` (Create Skill Version). In the returned `SkillVersion` object, it is the immutable, kebab-case `name` field.